**Build JWT in Zoom Scribe pipelines**

The Build JWT is the credential generated in the Zoom AI Services Scribe flow of the partner-built Zoom plugin for Claude, in the step before choosing fast mode or batch mode. The plugin's Scribe Transcription Pipeline use case treats it as a different credential type from a normal OAuth token, and it lists "wrong credential type (Build JWT vs normal OAuth token)" among the common failure points.